A contractor hired to build the product-description writer for a furniture retailer asks for permission to set up a telemetry export for his project. His manager is ready to approve, assuming the permission reaches only the one workspace where the contractor works.

On Claude Platform on AWS, that assumption is wrong. The export target is a telemetry destination, and a single destination can export telemetry from every workspace in the organization, in every region. The IAM actions that create or change one, `CreateAccountTelemetryDestination` and `UpdateAccountTelemetryDestination`, are account-scoped. They need `Resource: "*"`, and a workspace ARN on them has no effect, so the manager cannot narrow them that way.

Both actions should go only to principals trusted with all of the organization's telemetry. The retailer's platform lead holds them and creates the destination, and the contractor's role receives neither.